**Worked example: a landing page with a quote, a trial and a crossed-out logo**

Suppose a product counsel runs the marketing-claims-review skill from the product-legal plugin in Anthropic's claude-for-legal GitHub repository:

```
/product-legal:marketing-claims-review
[paste landing page copy]
```

The pasted copy contains a customer quote and a free trial that converts automatically. The counsel mentions that the page also shows a competitor's logo with a red X through it.

The quote and the trial each trigger a disclosure overlay, the skill's term for a fact pattern that brings an additional disclosure regime into play.

**The customer quote.** This falls under testimonials and reviews. The skill's position is that a material connection between the speaker and the advertiser is typically disclosable, and it directs Claude to research today's form and placement rules for that disclosure.

**The trial.** Free trial, auto-renewal and negative option offers share one overlay. Here Claude's assignment is to research the current conspicuousness and consent requirements for auto-conversion terms.

**How both are researched.** Claude is told to find the requirements currently operative in the applicable jurisdictions, to include platform policies and sector-specific rules in that search, and to confirm currency. Frequent updates to these regimes are the reason the skill gives for that last check.

**The logo.** Design and imagery are outside the skill, which reviews words only. Because the crossed-out logo implies a claim about the competitor, the skill has Claude flag it. The visual review itself stays with a person, since the skill treats it as a human judgment.